When does a Claude Haiku 5.5 conversation on the Messages API get summarized? In sessions that Anthropic ran on October 21, 2026, it happened at the first request where the entire prompt, with cache reads, cache writes, and the system prompt all counted, had reached a set number of tokens. Left at its default, that number is 150,000, and the lowest value allowed is 50,000. The number is called the trigger, and the feature it controls is compaction at a token threshold.